In code review, a teammate flags one line in a photo-album organizer. The Python service gives Claude a move-photos tool on the Claude API, and the line decides whether the destination is the family album by testing `'"album": "2024/family"' in raw_input`, where `raw_input` is the tool input as JSON text. It passes every test today.

The reviewer is right to object. Code that handles Claude's tool calls should never do raw string matching on serialized input, because model versions differ in how they escape forward slashes and Unicode characters. A check that works now can fail after a model change even though the album name is identical. The safe version parses the input and reads the field:

```python
import json

raw_input = '{"album": "2024\\/family"}'
is_family = json.loads(raw_input)["album"] == "2024/family"  # True
```

A JavaScript service would do the same with `JSON.parse()`.